Per-trial isolation means that every (case, rep) pair in a Claude API eval, that is, each repetition of each case, begins in a fresh environment. Nothing from a previous trial remains: no files, rows, git history, env vars or cached results. Without this isolation, three problems arise. The side effects of one case leak into the score of another, an agent can read hints left by an earlier run, and results come to depend on execution order.